OpenSSL 3 generates the certificate authority (CA) for the "Your own CA" option of a Claude Enterprise MCP tunnel in one command. Run it in bash or zsh from a new, empty directory:

```bash
(umask 077; openssl req -x509 -newkey ec -pkeyopt ec_paramgen_curve:secp384r1 \
  -pkeyopt ec_param_enc:named_curve -nodes -sha384 -days 1825 -keyout ca.key -out ca.crt \
  -config <(printf '%s\n' '[req]' prompt=no distinguished_name=dn x509_extensions=ca \
    '[dn]' 'CN=MCP Tunnel CA' '[ca]' basicConstraints=critical,CA:TRUE,pathlen:0 \
    keyUsage=critical,keyCertSign,cRLSign subjectKeyIdentifier=hash))
```

It writes the key to `ca.key` and the certificate to `ca.crt` under `umask 077`. The inline config sets the subject `CN=MCP Tunnel CA` and three extensions: `basicConstraints`, `keyUsage` and `subjectKeyIdentifier`. Use the resulting CA for this tunnel only.